**Code review: a desktop agent moving to Claude Fable 5.2**

A Python pull request prepares a computer use agent for Claude Fable 5.2 on Claude Platform on AWS. Computer use lets Claude control a desktop that the application runs. The author added the new computer toolset and kept the earlier tool as a fallback:

```python
tools = [
    {"type": "computer_toolset_20260801"},
    {"type": "computer_20251124", "name": "computer",
     "display_width_px": width, "display_height_px": height},
]
```

**Comment 1: the two entries conflict.** The toolset and `computer_20251124` can't appear in the same request. One has to go.

**Comment 2: the fallback would fail on this platform anyway.** Claude Fable 5.2, like Claude Mythos 5.2, refuses `computer_20251124` everywhere but Amazon Bedrock, and refuses `computer_20250124` on every platform. Both models take the toolset wherever computer use is offered, which for Claude Fable 5.2 covers Claude Platform on AWS. Keep the first entry only:

```python
tools = [{"type": "computer_toolset_20260801"}]
```

**Comment 3: the dispatcher needs updating.** The earlier tool, enabled by beta `computer-use-2025-11-24`, puts its action in `input.action` under a single tool named `computer`. It remains valid on models and platforms that offer it. The toolset works differently: the `name` of each `tool_use` block is the member being called, such as `left_click` or `screenshot`, and the block is marked `"toolset_name": "computer"`. Expect multiple blocks in many turns.

**Comment 4: consider the SDK class.** Python and TypeScript both have a computer toolset class, currently in beta, and it is the recommended place to start. It parses every action and constructs its result.